**Troubleshooting: a Managed Agents Outcome that does not reach `satisfied`**

These entries cover Outcomes in the Claude Managed Agents beta (`managed-agents-2026-04-01`). A writer agent builds an artifact from the `description` in a `user.define_outcome` event, and a grader agent checks it against the event's `rubric`.

*Symptom: the loop returns `failed`.* Compare the description with the rubric. They should agree on where the artifact lives and what format it takes. A description that asks for inline output, paired with a rubric that grades a file under `/mnt/session/outputs/`, is a contradiction, and the loop returns `failed` instead of thrashing through revisions. Make both texts name the same location and format.

*Symptom: the loop stops sooner than a strict rubric needs.* Check `max_iterations`. The default is 3 and the ceiling is 20. The Claude Cookbook research-brief example raised it to 5 to give the writer room under a demanding rubric.

*Symptom: every run uses up the cap and the grader keeps raising the same kind of issue.* The writer cannot act on the feedback it is getting, so you are paying for iterations that do not converge. Because the grader's explanation is the writer's only signal, look at whether the rubric mandates a feedback format. The Cookbook rubric requires this shape:

- Line 1: `Coverage N/7. Citations M/K verified.`
- One bullet for each failed coverage item, naming the item and the bar it missed, in one sentence at most.
- One bullet for each failed citation, also one sentence at most, written as `[n] domain - REASON. <what's wrong and what to do>`.